# The developer's computer in a HIPAA-ready Claude Code deployment

The HIPAA configuration is an organization setting on Claude Enterprise plans, for organizations that handle protected health information and have a Business Associate Agreement (BAA) with Anthropic. It restricts features in Claude Code, such as turning off the WebFetch tool. Two matters on each developer's computer remain with the organization: what local programs can reach, and what data stays on disk.

**Reach.** A program that Claude Code launches on a developer's computer has, by default, access to the same files and services as the developer. This holds for the shell commands Claude runs, for hooks and local MCP servers (including those a plugin supplies), and for programs started by a mod. Neither blocking a connector nor having WebFetch off changes that access. An organization that blocks the Slack connector stops Claude from using that connector, yet a hook or a shell command can still open a connection to Slack.

Bash sandboxing narrows this reach only in part, and it isn't a security boundary. Hooks, local MCP servers, and mods run outside the sandbox, and by default a developer can exclude commands from it. Anything else running on the machine has to be limited with the organization's device management and firewall tools.

**Data.** "Local mode" means a local session: Claude Code in the terminal, Claude Code in the Code tab of Claude Desktop, or Cowork in Claude Desktop. Claude Code (local mode) and Cowork (local mode) write session data to the developer's computer, and the organization is responsible for securing and deleting it. Cloud sessions are stored on Anthropic's servers instead. Transcripts from the Remote Control feature are stored in both places, on Anthropic's servers and on the computer.